**My callback got a call with the reason "Your organization requires approval for this tool". What am I supposed to do with it?**

Answer it in the callback. In the Claude Agent SDK, the reason `Your organization requires approval for this tool` accompanies calls to a claude.ai connector tool that your organization set to `ask`. An allow rule can't approve it, so it arrives at `canUseTool`.

Two other kinds of call are answered in `canUseTool` too: `AskUserQuestion`, and MCP tools marked `_meta["anthropic/requiresUserInteraction"]`, an annotation that requires Claude Code v2.1.199 or later. This holds in permission modes other than `dontAsk`. In `dontAsk` mode, which never prompts, all three kinds are denied.